# Decision guide: which toolset control covers which risk

The beta browser and computer toolsets in the Anthropic Python and TypeScript SDKs offer several constructor options for restricting an agent. Each one sees only part of what happens, so match the control to the need.

**A tool should never be available.** Use `configs`, which sets the enabled members (the individual tools of a toolset). Both classes accept it. Do not confuse it with `tool_configs` (TypeScript: `toolConfigs`), which holds fields for the `tools` entry such as `cache_control`.

**Calls need a case-by-case decision.** Use `confirm`, the callable that approves or refuses every call. Its view has limits:

- For the browser, an approval rests on the most recent state report from your driver, the code operating the browser. The page may change afterward, and the SDK does not look at it again before running the call.
- For the computer, `confirm` is given the tool and its input without the screen. A `left_click` at some point could press any button, and those values do not reveal which. Choose the tools that need approval according to the applications reachable on the desktop.

**Navigation should be restricted.** Pass `url_policy` (TypeScript: `urlPolicy`) to the browser class, and the SDK calls it before each `navigate` to a URL.

**Every route to a site must be covered.** The URL policy is insufficient alone, because `navigate` calls are all it sees. Clicked links, redirects and a page's own requests bypass it. Intercept requests in the driver to handle those.

**Files move in or out of the browser.** Set `file_policy` (TypeScript: `filePolicy`), which defines upload roots and download path exposure. Like the URL policy, it exists on the browser class only.